# What Get chat messages shows of a cloud session

A claude.ai chat can continue in a session in the cloud. For Claude Enterprise organizations, the Compliance API returns such a conversation as one chat. Claude's work appears in each message's `content` as `tool_use` blocks, which give a tool's `name` and `input`, and `tool_result` blocks, which give the output and are matched by `tool_use_id`. The Get chat messages response doesn't cover everything that happens in the session, and the gaps fall into three groups.

**Working files.** Suppose Claude runs a script that writes several intermediate files and then hands the user one spreadsheet. The files that Claude didn't give the user remain in the session. They are absent from both the `files` and `generated_files` arrays, and the API has no endpoint for downloading them.

**Delegated work.** Claude can pass a task to a subagent. The chat then contains the delegation, the result that came back, and the files and artifacts that the subagent created or sent. The rest of the subagent's tool calls, connector calls and web calls among them, are found in the remote session transcript. There they carry no mark that identifies them as a subagent's. One level deeper, coverage is incomplete: when a subagent runs a skill or another subagent, the calls made inside it are not always returned.

**Network traffic.** The connections that a session attempts aren't listed by any endpoint. A reviewer sees network activity only as far as it shows in the tool calls and tool results that the endpoints return.